Where does a developer find the hostname and the token of a tunnel just created for a private MCP server? For MCP tunnels on Claude Platform (research preview), both sit on the tunnel's own page in the Claude Console. The hostname has the form `abcd1234.tunnel.anthropic.com` and is labeled **Domain**. The other value, labeled **Token**, appears after the eye icon is clicked. The part of the page that holds them is the **Connection** section.